Four actions bring a question from Claude even when Always is selected in Settings > This Mac: altering an entire repeating series, editing an event that has invitees, changing more than five items at once, and deleting. A chat that isn't on screen, as with a message from the phone, can prompt one too. These rules govern Calendar and Reminders in Claude Duet for Mac, through which Claude reads, adds, changes, and deletes the Mac's events and reminders after being allowed. The feature is limited to Pro, Max, and Ultra plans in the United States.